`/scaffold-commerce-agent` is a command in the Claude Code plugin that ships with Claude for commerce, the open-source blueprint for commerce agents.

```
/scaffold-commerce-agent
```

It works in three steps. First it interviews you about your stack, and then it plays the plan back to you. Finally it scaffolds the agent on the blueprint's reference packages: a shopping agent for customers, a merchant agent for the people running the store, or both.